Combining the bash tool with the code execution tool in a Claude API request gives Claude two execution environments rather than one. Commands requested through the bash tool run in the developer's local bash session. The code execution tool works in Anthropic's sandboxed container. The two share no state, so the prompt should help Claude distinguish between them, for example by saying which environment holds the project's files.